**Savings of up to 90% on a long document sent to Claude**

Consider a tool that answers many questions about one lengthy manual and includes that manual in the system prompt of every Claude API request. The Claude API can cache this large context and cut costs by up to 90%. The feature that does so is called prompt caching. With the Anthropic Python SDK, the recommended way to turn it on is one extra argument to `client.messages.create`. The manual's text must stay byte-for-byte the same, since an edit invalidates the cache from that point onward.

```python
response = client.messages.create(
    model="claude-opus-5-6",
    max_tokens=16000,
    cache_control={"type": "ephemeral"},
    system="You are an expert on this large document...",
    messages=[{"role": "user", "content": "Summarize the key points"}]
)
```